Luis designed a ticket-booking system two years ago and is moving to another team. His successors will need to understand how the pieces fit together and why he chose a message queue over direct calls. He has a blank page and one week.

An architecture doc is the document type for this, and the `documentation` skill in Anthropic's Engineering plugin (anthropics/knowledge-work-plugins) gives it four parts: context and goals, a high-level design with diagrams, key decisions and trade-offs, and data flow and integration points. Luis would begin with what the booking system was meant to achieve, then draw its main components. His reasoning about the queue belongs under key decisions and trade-offs. The final part traces how a booking moves through the system and where it connects to other services.